General aviation pilots, often shortened to GA pilots, who want airfield reports, fee information and aviation data while planning a flight with Claude can find a plugin for that purpose in the Claude marketplace. It is called Airfield Directory. The phrase "AI co-pilot for flight planning" is how the plugin's own marketplace listing characterizes it.